# Decision guide: which runner for a one-off command in an Agent Skill

A one-off command is a line in an Agent Skill's `SKILL.md` that calls an existing package without any `scripts/` directory. It relies on a runner that resolves dependencies at runtime, and the package's ecosystem decides which runner fits.

**Is the tool a Python package?** The standard recommendation is `uvx`, which ships with uv. It runs packages in isolated environments and caches aggressively, so repeat runs are near-instant. `pipx` is the mature, reliable alternative, and it is more widely available from OS package managers (`apt install pipx`, `brew install pipx`). It isolates packages too. Neither runner comes with Python, so each needs a separate install.

```bash
uvx ruff@0.8.0 check .
pipx run 'ruff==0.8.0' check .
```

**Is it an npm package?** `npx` comes with Node.js and needs no extra install. It downloads the package on demand, runs it and caches it, and `npx package@version` pins the version. `bunx` ships with Bun and is a drop-in replacement, but it is appropriate only when the user's environment has Bun rather than Node.js.

```bash
npx create-vite@6 my-app
bunx create-vite@6 my-app
```

**Does the environment use Deno?** `deno run` ships with Deno and runs scripts straight from URLs or specifiers. Filesystem or network access requires permission flags such as `--allow-read`, and `--` separates Deno's flags from those of the tool.

```bash
deno run --allow-read npm:eslint@9 -- --fix .
```

**Is it a Go package?** `go run` is part of the `go` command, so no extra tooling is involved. It compiles and runs the package directly. Pin a version or write `@latest` to make the command explicit.

```bash
go run golang.org/x/tools/cmd/goimports@v0.28.0 .
```